**What happens behind the scenes when I ask Claude to compare two studies stored in Benchling? I'd like to know where the content of the answer comes from.**

It comes from your own Benchling data, in two stages. First, Claude connects to Benchling's agents to retrieve the data for the studies you named. It then synthesizes that material into a comprehensive summary and highlights the key differences between the studies. Differences might include animal model, dose range, or the scope of tissue collection. This requires the Benchling connector, which you add in Claude from Customize → Connectors by signing in with your Benchling account.